A designer on a mobile app team has a notebook of untested ideas. His manager doubts that shortening the release cycle would improve the product and suspects it would only add churn.

Spotify's experience bears on that doubt. Niklas Gustavsson, the company's Chief Architect and VP of Engineering, told Anthropic's Boris Cherny in the Office Hours interview that Spotify has optimized for getting an idea into production quickly for as long as it has existed.

His reason was feedback. Spotify has lots of ideas to validate and explore, and the feedback comes sometimes from internal users and sometimes from external users. In both cases, Gustavsson said, Spotify found that the faster it iterates, the better the products it builds and the faster it ships them to users. He called quick validation super important and said agents are certainly part of that loop.